CMEK (customer-managed encryption keys) is adopted one workspace at a time in a Claude Platform organization that has legacy zero data retention (Legacy ZDR). You switch the workspace that will hold the key to Standard data retention (30 days), and your other workspaces keep Legacy ZDR. Choose that workspace carefully, because its retention can't be turned off after the key is attached.